**Awaiting a Foundry request in an asyncio program**

Nadia's Python service for a property agency is built on `asyncio`. She needs it to ask Claude for listing blurbs through Foundry, and so far she has pushed an ordinary blocking call into a separate thread to keep the rest of the program moving.

The Anthropic Python SDK offers an asynchronous Foundry client, `AsyncAnthropicFoundry`. Nadia creates it with `api_key` and `resource`, the name of her Foundry resource, and puts `await` in front of `client.messages.create` inside an `async def` function:

```python
from anthropic import AsyncAnthropicFoundry

async def main():
    client = AsyncAnthropicFoundry(
        api_key="...",
        resource="my-resource",
    )

    message = await client.messages.create(
        model="claude-sonnet-5-6",
        max_tokens=1024,
        messages=[{"role": "user", "content": "Hello!"}],
    )

    for block in message.content:
        if block.type == "text":
            print(block.text)

import asyncio
asyncio.run(main())
```

The last line, `asyncio.run(main())`, starts the function, and the loop prints the reply's text blocks.